**Q: Need something I can paste into a script to see strict tool use working. Python, please.**

This uses the Anthropic Python SDK and `claude-opus-5-6`:

```python
client = anthropic.Anthropic()

response = client.messages.create(
    model="claude-opus-5-6",
    max_tokens=1024,
    messages=[{"role": "user", "content": "What's the weather like in San Francisco?"}],
    tools=[
        {
            "name": "get_weather",
            "description": "Get the current weather in a given location",
            "strict": True,
            "input_schema": {
                "type": "object",
                "properties": {
                    "location": {"type": "string"},
                    "unit": {"type": "string", "enum": ["celsius", "fahrenheit"]},
                },
                "required": ["location"],
                "additionalProperties": False,
            },
        }
    ],
)
print(response.content)
```

The line that enables strict mode is `"strict": True` in the tool's dictionary. Look in `response.content` for the `tool_use` block; when the stop reason is `tool_use`, its `input` matches the schema and its `name` is valid.